**Briefing: Anthropic API version 2026-10-21**

Anthropic's changelog on claude.com announced, in an entry titled "API version 2026-10-21 and new major SDK versions," that API version 2026-10-21 was out. The same entry covered a set of new major versions of Anthropic's client tooling, and it pointed users to a migration guide that walks through the upgrade.

Two kinds of version number appear in this announcement, and they are easy to confuse. The API version, 2026-10-21, is written as a date and is something a client sends to the API. The SDK and CLI versions, such as 2.0.0, number the releases of the client software itself: the SDKs (language libraries for calling the API) and the ant CLI (the command-line tool).

The link between the two is the default. The new major versions of the client SDKs and of the ant CLI send API version 2026-10-21 by default. Eight releases do so:

- Python SDK 2.0.0
- TypeScript SDK 1.0.0
- C# SDK 13.0.0
- Go SDK 2.0.0
- Java SDK 3.0.0
- PHP SDK 1.0.0
- Ruby SDK 2.0.0
- ant CLI 2.0.0

The numbers differ from language to language, so no single SDK version number identifies the whole set. A Java developer gets 2026-10-21 as the default with Java SDK 3.0.0, while a C# developer gets it with C# SDK 13.0.0.